Every time Amara asks Claude Code for help with her team's mobile app, she retypes the same preamble from a sticky note: how the team names components, which command runs the tests, and a reminder to stay out of the folder of generated code. She wants to stop repeating herself.

Claude Code has a way to learn a repository. Running the `/init` command generates a `CLAUDE.md` file, and Amara then adds the project knowledge that the sticky note held. Three kinds of information belong there: her conventions, her test commands, and any directories that should not be modified.

After running `/init`, she adds lines such as these to `CLAUDE.md`:

```
Conventions: component names use PascalCase.
Test command: npm test
Do not modify: src/generated/
```

Generating the file is only the first step, since the team-specific rules are hers to add. A useful `CLAUDE.md` snippet is also worth posting in the team's channel.